The `examples/` directory in anthropics/anthropic-sdk-php, the repository of the Anthropic SDK for PHP, is outside the reach of the code generator that produces most of the SDK. CONTRIBUTING.md states that the generator will never modify the contents of this directory. Contributors can therefore freely edit any file in `examples/` and add to it.